Counting requests shows the gap between two kinds of Claude API tools. A question answered by a function in the developer's application, such as `get_weather`, costs two: one that yields Claude's call and one that sends the output back. A question answered by searching the web gets its cited results in the response to the original request, unless the search is grouped in parallel with a call to such a function. The two-request pattern is that of client tools; the single-response pattern is that of the web search server tool.